The Plugins API, available to Claude Enterprise organizations, reads plugin marketplaces and sets an organization marketplace's default installation setting. A marketplace holds plugins, and its default is the organization-wide value for every plugin in it that has no setting of its own. The API does not manage the life cycle of a marketplace. Creating one, connecting it to a repository and deleting it are done in claude.ai.